Setting `setup.enabled: false` in the Helm chart for MCP tunnels on Claude Platform, a research preview feature, means that no setup component runs and that you provide the tunnel token and server certificate manually. The chart calls this External mode. Left at its default, `setup.enabled: true`, the value selects programmatic access, where the `setup` binary obtains the credentials through Workload Identity Federation. The chart's name for that default is Managed mode.